When an AI assistant proposes a slide or a quiz question, a plain yes or no is not the response that educators are taught to give. The better reply states the reason the proposal suits, or fails to suit, the particular students in the class, and the material improves over repeated rounds. Claude Academy's AI Fluency for Educators course names this iterative practice the Description-Discernment loop.